**Are URLs in tool output fetchable, and can I change that?**

*I always believed web fetch only touched links a human typed. Then Claude opened one that came back from my database query tool. How do I prevent it?*

URLs in client-side tool results, meaning the output of tools your application runs, count as a valid source for the web fetch tool, alongside URLs in user messages and in earlier web search or web fetch results. To exclude them, add `url_sources` to the tool definition in your Messages API request:

```json
{
  "type": "web_fetch_20250910",
  "name": "web_fetch",
  "url_sources": {
    "client_tool_results": { "type": "none" }
  }
}
```

With this setting, Claude doesn't fetch URLs that appear only in client-side tool results. It is one of the options to consider if data exfiltration is a concern.